**Q: I assumed Fastly's plugin for Claude was only a helper for writing VCL. Does it do anything once the code is written, or am I on my own for deployment?**

It goes well beyond VCL authoring. Fastly's listing in the Claude plugin marketplace says the Fastly Agent Toolkit covers the full Fastly development lifecycle. Writing and linting VCL is the first part of that range. The toolkit also covers running Fastly Compute applications locally and managing services, caching, security and deployment. Those management tasks go through the Fastly CLI and the Fastly API. By Fastly's account, then, deployment is inside the toolkit's scope along with coding and local runs.